**Worked Example: A Sales Manager's Questions to Claude with Sybill Connected**

Consider a hypothetical sales manager whose team has connected Sybill, a Claude marketplace plugin for asking about sales calls, deals and pipeline. Sybill's listing says that after connection a user can ask anything about sales conversations, deals and pipeline. It also says the answers are grounded in CRM (customer relationship management) data, MEDDIC scores, AI-generated summaries and real call transcripts.

The manager's questions below are illustrations, each matched to one of the four uses that the listing names.

| Example question | Use named in Sybill's listing |
|---|---|
| "What follow-ups came out of yesterday's calls?" | Surfacing action items from calls |
| "Which deals look shaky?" | Identifying at-risk deals |
| "What have we discussed with this customer before tomorrow's meeting?" | Preparing for meetings with full conversation history |
| "What keeps coming up across my reps' conversations?" | Spotting patterns across a team's interactions |

The Sybill plugin supplies five tools to Claude: `list_deals`, `get_deal`, `list_conversations`, `get_conversation` and `ask_sybill`.

Questions like these concern information that is spread over several places. Sybill's listing addresses that directly: it claims that Sybill takes the fragmented signals found across calls, emails and CRM and unifies them into one coherent picture that Claude can reason over.